**Agent has several MCP servers. Must I allowlist each host by hand?**

No. Claude Managed Agents (beta) has a switch for this in a cloud environment's `limited` networking config, the mode that restricts the sandbox's outbound traffic. Setting `allow_mcp_servers` to `true` permits outbound access to the MCP server endpoints configured on the agent, on top of whatever hosts appear in `allowed_hosts`. The default is `false`, so you have to turn it on. With the Python SDK:

```python
environment = client.beta.environments.create(
    name="api-access",
    config={
        "type": "cloud",
        "networking": {
            "type": "limited",
            "allowed_hosts": ["api.example.com"],
            "allow_mcp_servers": True,
        },
    },
)
```

Other SDKs spell it differently: `allowMcpServers` in Java, `allowMCPServers` in PHP, `AllowMcpServers` in C#, and `AllowMCPServers` in Go.